The `agent` argument of `anthropic_beta_deployment`, a resource in the Anthropic Terraform provider, is required and names the agent to deploy. It does not take the agent's ID directly. Instead it contains a second, also required, object called `agent`, and that inner object holds two attributes: `id` (String), the agent's ID, and `version` (Number). The agent must exist and must not be archived.

```terraform
agent = { agent = { id = "agent_011CZkYpogX7uDKUyvBTophP" } }
```